**No name and no findings yet**

A production planner scanning the defect dashboard spots an entry with nobody responsible and no cause listed. He asks why the page does not simply put in the likeliest person.

The claude-for-manufacturing plugin's quality register record contract forbids that. The `owner` field holds the person named as owner in the run and is never guessed. When it is null, the Quality Register page reads *unassigned*, and the value is never filled in by the reader.

Null investigation fields get their own label, *not yet investigated*. These are the fields that the `root-cause-capa` skill adds from the 8D investigation, such as `eight_d_step` and `leading_cause`. A skill never writes a field it does not know yet; it leaves the field null, so the planner sees a label in place of a guess.